The barcode-generator component belongs to the Barcode Generator plugin on the Claude marketplace. Its description says to use it when someone needs a barcode, a QR code or a sheet of barcode labels to print. The examples it gives include price labels for a shop or a market stall, inventory or asset stickers, and numbered labels. It ships in the plugin next to a second component, Pagespool for Zint.